**How a finished vendor review is laid out**

Seven sections make up the report, and a short recommendation of 2-3 sentences opens it, under a header that records the vendor, the date and whether the review is New, Renewal or Comparison. This is the Markdown layout used by the `/vendor-review` skill from Anthropic's Operations plugin (anthropics/knowledge-work-plugins). Its section headings appear in this order:

```markdown
### Summary
### Cost Analysis
### Risk Assessment
### Strengths
### Concerns
### Recommendation
### Negotiation Points
```